An in-house lawyer finished configuring his AI governance assistant some time ago. He now sees nothing in the folder where the settings are supposed to live and fears the work is lost.

The cold-start-interview skill in the ai-governance-legal plugin, part of Anthropic's claude-for-legal repository, migrates old setups. It looks at the old cache path:

```
~/.claude/plugins/cache/claude-for-legal/ai-governance-legal/*/CLAUDE.md
```

If a populated CLAUDE.md exists there, meaning one with no `[PLACEHOLDER]` markers, and none exists at the config path, the skill copies the file to the config path:

```
~/.claude/plugins/config/claude-for-legal/ai-governance-legal/CLAUDE.md
```

It then tells the user what was migrated. If the lawyer's completed practice profile is still in the cache location, running `/ai-governance-legal:cold-start-interview` carries it forward.